**Listing spend limit increase requests in the Claude API**

The Claude API has an endpoint called List Spend Limit Increase Requests, reached with `GET /v1/organizations/spend_limit_increase_requests`. It returns spend limit increase requests ordered with the most recent first, so the top of an unfiltered result shows the newest requests.

The response body has two top-level fields. `data` is an array of `SpendLimitIncreaseRequest` objects, one per request. `next_page` is a string or null, and it carries the cursor used to ask for further results.

Two behaviors shape what appears in `data`. First, the person who made a request, called the requester, must still be a member. When a requester is no longer a member, the endpoint excludes that person's requests, which means the list is not a complete record of every request ever made. Second, a request that is still pending includes a live `spend_summary` for its requester.

The endpoint's example 200 response shows a request object with these fields:

- `id`
- `actor`
- `created_at`
- `period`, shown as `"daily"`
- `resolution`, shown as `{"type": "decision"}`
- `resolved_at`
- `resolved_by`
- `spend_summary`
- `status`, shown as `"approved"`
- `type`, which is `"spend_limit_increase_request"`

The `created_at` and `resolved_at` values in that example are timestamp strings such as `"2019-12-27T18:11:19.117Z"`.